Instant Website by WeInc, a plugin for Claude, shows a private preview of a new site straight away in the chat. Nothing goes public until the user says yes. After that approval, according to WeInc's listing, the site is live on its own weinc.app address in seconds, specifically under 9, and Claude tells the user how long it took. The tool that puts the site live is `publish_website`.